A spreadsheet-cleanup product uses a Claude agent to fix dates and merge duplicate rows. The work involves only the customer's data, with no pages to look up or download, so the Rust developer wants those abilities switched off.

The agent toolset in Managed Agents (beta) has a web fetch tool and a web search tool, and both should be turned on only when the job needs the web. This job doesn't. In the Anthropic Rust SDK each tool is disabled with its own `.add_config(...)` call on the toolset:

```rust
use anthropic::types::beta::agents::{
    BetaManagedAgentsAgentToolset20260401Params,
    BetaManagedAgentsWebFetchToolConfigParams,
    BetaManagedAgentsWebSearchToolConfigParams,
};

let toolset = BetaManagedAgentsAgentToolset20260401Params::new()
    .add_config(BetaManagedAgentsWebFetchToolConfigParams::new().enabled(false))
    .add_config(BetaManagedAgentsWebSearchToolConfigParams::new().enabled(false));
```

Fetch and search have separate config types, so turning both off takes both lines. The toolset is then attached with `.add_tool(toolset)` on `AgentCreateParams` when the agent is created.